**Q: On Canopy's Kanban cards, Space opens the issue, right? And what does a card look like?**

Space does not open it. In the Canopy build plan (`prompts/canopy/BUILD_PLAN.md` in Anthropic's archived riv2025-long-horizon-coding-agent-demo repository), Space selects a card, while Enter or a click opens the issue.

Visually, a card has 12px padding, a white background, an 8px border radius and a subtle shadow, `0 1px 3px rgba(0,0,0,0.1)`. It shows the issue type icon and key in small gray text, a summary truncated at 2 lines, a story points badge at bottom left if points are set, and up to 3 labels as small colored dots or pills. The bottom row carries the assignee avatar with the due date or flags.